**The code execution container across PTC responses**

The code execution container is identified by an ID and carries an expiry timestamp, and the Claude Cookbook's Python tutorial on programmatic tool calling (PTC) printed both after API responses. PTC is the Claude API feature that lets Claude's code call tools from the code execution environment. In the example run of November 24, 2025, on `claude-sonnet-4-6`, two consecutive responses showed the same ID, `container_011CVSAwq5J4vNPi3A4P2Rwh`. The expiry shifted a little later between them, from 05:41:17 to 05:41:19 UTC on that date.